**Two questions to ask about an API key after a refusal**

First, was a valid key included in the request? If it was absent or invalid, Claude Managed Agents (beta) responds with status 401, labeled `authentication_error` in the inner `error.type` field of the error body. Second, is the key allowed to perform this operation? If it has no permission for it, the status is 403 and the label is `permission_error`. The status code shows which of the two questions needs attention.